So that sailors never wait, a passage-planning assistant on Claude Opus 5.5 fires a second request to condense a long chat while the conversation carries on, then substitutes the summary for the older turns.

This is background compaction, and it breaks preserved thinking: the `thinking` blocks that remain were signed against messages that the summary has replaced. Tail-kept compaction, which keeps the latest turns after a summary, has the same problem. Both are Tier 3 (Recurring) causes, which cost again in every conversation that reaches them.

With the `compact-2026-09-04` beta (on-demand compaction), background and keep-tail compaction become append-only, so nothing already sent is edited. Without the beta, neither has an append-only client-side form. The recommended shape then is simple compaction, done synchronously. A team that keeps its design should measure the drops, and either send `drop_block` from the swap onward or strip the thinking from the kept turns.